# Design note: when "create a key with more scopes" is the wrong runbook step

Our runbook for the Claude Compliance API has a default for 403 scope errors, plus three exceptions that on-call staff should recognize.

## The default

Most 403 responses mean that a valid key lacks a scope, which is a permission the endpoint accepts. A Compliance Access Key (`sk-ant-api01-...`) keeps the scopes it was created with, so gaining another one always means issuing a new key. On read endpoints, staff will see `read:org_audit` in the `Needed one of:` list. That read-only audit scope is good for every Compliance API read endpoint, so it is an alternative to the endpoint-specific scope. It is not an extra requirement.

## Exception 1: Safety Cases

On the Safety Cases API, the key's creation time matters. A Console Admin API key (`sk-ant-admin01-...`) made before that API became available to the organization receives a 403. The remedy is a Console Admin API key created while the API is available.

## Exception 2: flagged message reads

A 403 on a flagged message read can come with causes and messages of its own, so the scope default should not be applied automatically. Such a read also needs no API key when it sends an access token. If that token is invalid, expired or revoked, the response is a 401, and the token is the credential to investigate.

## Exception 3: project and file deletes

For a project in the new projects experience, organization settings can refuse a project or file delete. The result is a 403 that is not about scope and usually includes an error code. Our client logs `error.details.error_code` when it is present, together with the `request-id` header.